A developer who has one skill on the Claude API and wants to see which versions of it exist sends a GET request to that skill's versions path. The path starts with `/v1/skills/`, continues with the skill's ID, and ends in `/versions`. Written in full, the route is `GET /v1/skills/{skill_id}/versions`, and the operation is named List Skill Versions. Each call covers only the skill named in the URL.